# Browser permissions in Claude Code's Chrome integration

When Claude Code controls a browser through the Claude in Chrome extension, access is granted site by site: Claude Code asks, and your approval lets Claude act on that site. The session's permission mode then shapes how often you are asked.

**Auto mode.** In this mode a classifier can approve a call by itself. If the classifier approves a browser call to a site, the extension can skip its own per-site check for that call. The shortcut doesn't apply when your permission rules deny any site to Claude in Chrome.

**VS Code sessions.** A prompt for a browser action shows up as a card in the chat panel. In Manual mode and Accept edits mode, Claude Code asks before most browser actions on a site you haven't allowed, in a session that connected to the browser at start because the **Enabled by default** setting is on. In Auto mode and Bypass permissions mode, Claude Code can carry out most browser actions without asking.

**Plan mode.** Four kinds of browser call raise a permission prompt here:

1. Recording a GIF.
2. Opening a new tab.
3. A `tabs_context_mcp` call that sets `createIfEmpty`.
4. A `browser_batch` call that contains any of these actions.

An exception covers GIF recording and new tabs. In an interactive CLI session where bypass permissions mode is available and feature-flag fetching is off, those calls go through without a prompt. All of the conditions have to hold, so a VS Code session in plan mode falls outside this exception.